**How many keys do several EFS regions need?**

Using more than one region (endpoint group) with Enterprise Frontier Safeguards (EFS, beta) for Claude on Google Cloud doesn't call for one key per region: a platform that brings its own key can cover several regions with a single one. Data residency rules decide where it should be located. The key lives in a Cloud KMS key ring, so the ring is created first, and then the key with `--purpose=encryption --protection-level=hsm`.

```bash
gcloud kms keyrings create KEY_RING --project=KEY_PROJECT_ID --location=LOCATION

gcloud kms keys create KEY --project=KEY_PROJECT_ID \
  --keyring=KEY_RING --location=LOCATION \
  --purpose=encryption --protection-level=hsm
```